**A colleague told me the Sourcegraph plugin for Claude Code can pull up a file from a different repo and give me a summary. Is that true, and which command does it?**

Your colleague is right, and the command is `/sourcegraph:sg-file`. It retrieves a file from any repository and summarizes it. The result also highlights the key symbols in that file and suggests related files to explore, which gives you a next step when the code is new to you. The Sourcegraph plugin works through an MCP connection to your Sourcegraph instance, so set the `SOURCEGRAPH_ENDPOINT` and `SOURCEGRAPH_ACCESS_TOKEN` environment variables before you use the command.